Which of two models is cheaper for generating weekly workout plans? A fitness app's developer guesses token counts from character lengths, multiplies by one price typed at the top of a spreadsheet, and picks a winner.

Both shortcuts are unsafe in an eval. String-length estimates are off by enough to reverse a cost comparison, and a flat assumed rate should never be used.

The Claude API response carries a `usage` block with the real counts. For every row, the developer records four of them: input, output, cache-read and cache-write tokens. Cost is then derived from those recorded tokens at the rates of the model that the row actually used, which can be read from `model` in the response. Cache rates belong in the calculation too, and the price of a cache read differs by model, so no single figure covers every row.